"With different supports, not different tasks" describes how the Below, At and Above tiers of a differentiated social studies lesson should vary. Students in every tier share one essential question and one source context, so that below-level students are not left with drill worksheets while their classmates work with rich primary sources. This engagement requirement is part of R2 in `references/social_studies.md`, loaded by the `k12-lesson-differentiation` skill.